John Ruelas is a staff software engineer at Ramp whom Anthropic quoted on the writing of Claude Opus 5.5 in a November 12, 2026 article. Ruelas said: "It writes like a good colleague, and follows our writing rules. A design spec came out usable with very minimal edits, and when it rewrote one of our prompts I preferred its version to my own."